**Q: Our computer use prototype works on the Messages API, and management wants it moved to Claude Managed Agents. Does the toolset carry over?**

Currently it doesn't. `computer_toolset_20260801` and `browser_toolset_20260801` are client toolsets, meaning one `tools` entry that declares a fixed group of Anthropic-defined member tools for your application to execute. They are Messages API tools and aren't currently available as agent tools in Claude Managed Agents.

Managed Agents offers a different selection: its own built-in agent toolset, MCP toolsets and custom tools. A port would have to be built from those options. If the project depends on the Anthropic-defined computer use or browser use toolset itself, that part needs to stay on the Messages API for now.